Claude on Google Cloud's Vertex AI offers fully managed and serverless models as APIs. Because of this, government agencies do not need to provision or manage infrastructure when they implement AI solutions. Anthropic described the offering this way in its April 2, 2025 announcement that Claude was authorized for FedRAMP High and DoD Impact Level 2 workloads on Vertex AI.